**Trace: a video transcode cancelled while Claude is waiting**

This trace follows an async tool call on the Claude API, `toolu_01`, which runs transcode job 7.

1. The application sends a progress update, a later result with `"status": "running"`, saying that 40 of 90 segments are done.
2. Claude responds by calling `wait` (`toolu_02`), and the application holds that call unanswered.
3. Five more segments finish, and then the user closes the session.

After stopping the transcoder in its own code, the application appends one `user` message:

```json
{
  "role": "user",
  "content": [
    {
      "type": "tool_result",
      "tool_use_id": "toolu_01",
      "content": "Job 7: segments 41 to 45 done. This tool call was stopped before it finished. Its outcome is unknown.",
      "status": "failed"
    },
    {
      "type": "tool_result",
      "tool_use_id": "toolu_02",
      "content": "A result arrived."
    }
  ]
}
```

The `failed` content runs in a fixed order: what identifies the work, then unsent output, then the closing text. The second block exists because a `tool_use` block left without a result in the last response is answered in the same message. Had the unanswered call been a server tool call or an MCP connector call, the separate rules for requests with server tools would apply.

No request goes out. Work on this conversation has stopped, so the stored result takes effect the next time the conversation is sent. If the user had cancelled only this job and kept chatting, the result would ride in the next request.

**Variant.** Suppose no Claude response followed the update in step 1. A message holds one result per call, so the `failed` result would replace the update instead of joining it, and the text about the first 40 segments would be copied into the new `content` to avoid losing it.